**Short checklist for keeping Claude agent costs under control?**

Four items:

1. **Choose a fitting model.** Start with Claude Opus 5.6 for most workloads, then try a lower effort level, Claude Sonnet 5.6 or Claude Haiku 5.5, comparing cost per completed task.
2. **Cache repeated context.** Prompt caching lowers what you pay for context that is sent again.
3. **Batch what can wait.** Send non-time-sensitive tasks through the Batch API. Its discount isn't available inside Claude Managed Agents sessions, which have no batch mode.
4. **Watch token consumption.** Tracking usage patterns shows where further savings are.

If your agent application runs at high volume, you can also ask Anthropic's enterprise sales team about custom pricing arrangements at claude.com/contact-sales.